**How to grant permissions for a batch job on Claude Platform on AWS**

Claude Platform on AWS controls access through AWS IAM, and every API route maps to an action with the service prefix `aws-external-anthropic`. To build the action list for a job that processes prompts in batches, follow the job's calls in order.

1. **Look up a model.** `GET /v1/models` needs `ListModels`. Fetching one model with `GET /v1/models/{id}` needs `GetModel`.
2. **Measure a prompt and try it once.** Counting tokens with `POST /v1/messages/count_tokens` needs `CountTokens`. Sending a trial request to `POST /v1/messages` needs `CreateInference`. These are separate actions, so grant each one that the job uses.
3. **Submit the batch.** `POST /v1/messages/batches` needs `CreateBatchInference`.
4. **Check on it and collect the output.** `GetBatchInference` authorizes `GET /v1/messages/batches/{id}` for metadata and also `GET /v1/messages/batches/{id}/results` for the results. A principal that can read a batch can therefore download its results.
5. **Manage existing batches.** Listing with `GET /v1/messages/batches` needs `ListBatchInferences`, stopping one with `POST /v1/messages/batches/{id}/cancel` needs `CancelBatchInference`, and `DELETE /v1/messages/batches/{id}` needs `DeleteBatchInference`.

A job that makes all of these calls needs the following actions:

```text
aws-external-anthropic:ListModels
aws-external-anthropic:GetModel
aws-external-anthropic:CountTokens
aws-external-anthropic:CreateInference
aws-external-anthropic:CreateBatchInference
aws-external-anthropic:GetBatchInference
aws-external-anthropic:ListBatchInferences
aws-external-anthropic:CancelBatchInference
aws-external-anthropic:DeleteBatchInference
```

If the job authenticates with an API key (bearer token) rather than AWS SigV4, add `CallWithBearerToken`, which maps to no route. CloudTrail classifies all nine listed actions as Data events, its category for high-volume data-plane operations.